Elevator technicians use a field-service app to ask questions about equipment manuals. Most manufacturers supply ordinary files, but one sends manuals that ask for a password when opened. The developer wonders whether those locked files can go to Claude like the rest, and whether the other manuals need converting to some special layout.

PDF support in the Claude API has a simple format rule. Claude works with any standard PDF, so the ordinary manuals can be sent as they are. The PDF must not be password-protected or encrypted, which rules out the locked manuals in their current form.

The developer should obtain or save a copy of each locked manual with no password and no encryption, then send that copy in a `document` content block through the Messages API. Adding a check at upload time lets the app tell technicians early that a protected file can't be used.